**I tell my team never to use a `*.localhost` hostname for an MCP server's token endpoint over HTTP, because Claude Code rejects it. A colleague says it works for her. Who's right?**

It depends on the Claude Code version. Before v2.1.348, Claude Code refused to send an MCP OAuth token request to an `http://` token endpoint at `*.localhost`, so your rule matches those earlier versions. From v2.1.348, `*.localhost` is exempt from the HTTPS requirement on the v2 MCP runtime, alongside `localhost`, `127.0.0.1`, and `::1`. An `http://` token endpoint at any other address is still refused by default, with the error `Refusing to send credentials to non-https token endpoint`.